**`only managed settings can add it`**

If a request from a command in Claude Code's Bash sandbox keeps failing and Claude reports that the sandbox network proxy's reason is `only managed settings can add it`, editing personal or project settings is not the remedy. The website or server in question has to be allowed by someone else. That person is an admin, and the place the admin adds the host is managed settings.